Five hundred files is the most that one Claude Managed Agents session (beta) supports. Within that ceiling, an agent that needs several inputs, such as a configuration file and a script, gets them through one entry per file in the session's `resources` array. The entries share a shape: `type` equal to `"file"`, a `file_id`, and an optional `mount_path`. This Python list mounts two uploads:

```python
resources = [
    {"type": "file", "file_id": "file_def456", "mount_path": "/config.json"},
    {"type": "file", "file_id": "file_ghi789", "mount_path": "/src/main.py"},
]
```